**Prompt v1 and prompt v2 in the Claude Academy eval example**

The prompt evaluation example in Claude Academy's course "Claude with Google Cloud's Vertex AI" compares two Python prompt templates. Prompt v1 scored 7.66:

```python
prompt = f"""
Please answer the user's question:

{question}
"""
```

Prompt v2 adds one instruction and scored 8.7:

```python
prompt = f"""
Please answer the user's question:

{question}

Answer the question with ample detail
"""
```

Prompts are scored by averaging a grader's ratings of the responses. The higher score for v2 is objective evidence that the more specific instruction improved the prompt's performance in this example.